Claude Opus 4.8, Claude Opus 4.7, and Claude Sonnet 5 can't act as advisors for requests that run on Claude Sonnet 5.5. If code built for Claude Sonnet 5 names one of those three in that role, the choice has to be revisited during migration, since the advisor tool rejects each of them with Claude Sonnet 5.5.